**Q: If my team commits a `claudeMdExcludes` list, does my local one replace it? And could I use mine to skip the CLAUDE.md our company pushes out?**

Your list adds to theirs. Claude Code accepts `claudeMdExcludes`, the setting that keeps matching CLAUDE.md files from loading, at any settings scope: user, project, local, or managed. The arrays from each scope are merged, which lets a team set project-level defaults while each person adds local overrides on top.

The company file is a different matter. A managed CLAUDE.md file deployed by your organization is not skipped even when a pattern matches it, and that holds no matter which scope the pattern comes from.